**Q: I've been hunting through the road trip planner's server code for the call that sends each reply to the reviewer agent. The app fires that after every answer, doesn't it?**

It doesn't, and there is no such call to find. In this Claude Managed Agents quickstart (`managed-agents/roadtrip-planner` in anthropics/claude-quickstarts), the planner's `multiagent` roster, its list of agents it may work with, grants the ability to request a review. The planner's own system prompt decides when to use it. As the README describes the `claude-sonnet-5` planner, a new day-by-day itinerary gets reviewed and a quick factual answer does not.

Sending the draft is neither a tool call nor an app request. Its only trace is the thread events in the session.